**`CallToolResult` and Claude Agent SDK content blocks**

`CallToolResult` is a type defined in the specification of MCP, the Model Context Protocol. It is the origin of the content block shapes that custom tool handlers return in the Claude Agent SDK, in both Python and TypeScript. An image block with `type`, `data` and `mimeType`, and a resource block with `type` and a nested `resource` object, both take their form from this type. The full definition is in the MCP specification at https://modelcontextprotocol.io/specification/2025-06-18/server/tools#tool-result.